The pull request for a self-storage operator's new late-payment procedure shows one name twice: once as author and once as approver. The procedure will guide the company's Claude-based tenant support tool.

This procedure is an Agent Skill (a directory with `SKILL.md` and any bundled files), and enterprise guidance calls for separation of duties: Skill authors should not be their own reviewers. A second person has to review it.

Approval in the create-and-review step rests on two required items. The first is a security review that follows the review checklist, which includes reading all directory content, running scripts in a sandbox, and checking for adversarial instructions, network calls and hardcoded credentials. The second is an evaluation suite. The author is also expected to follow Skill authoring best practices. The team reopens the request and assigns it to a colleague.